**Q: My tool calls with Claude work, but the whole thing feels fragile and expensive. Is there an Anthropic course for the stage after "it works"?**

Yes. "Tool use with the Messages API" on Claude Academy (academy.claude.com) is built for developers whose tool use already runs. It takes that working setup and teaches how to make it reliable, responsive, and cheaper to run. After that, it covers adding the tools Anthropic provides, such as the code execution tool and the web search tool.

The course fixes one problem at a time, in order. Each main lesson shows how Meridian, a fictional engineering consultancy, solved one problem, and you apply the same fix to your own tools afterwards.